A translation marketplace's ops bot posts to the team channel after each workspace removal, but it knows only "done" and "try again." Its developer wants a message that tells people what to do next. The targets are Claude Enterprise projects in the new projects experience, removed with the Compliance API's Delete project endpoint.

The response status sets the next step:

| Result | Meaning |
| --- | --- |
| 200 | The project is gone. |
| 403 | Organization settings refused the delete. |
| 409 | Sessions block the delete, and nothing was deleted. |
| Timeout, 429, or 5xx | Partial-delete and retry handling applies. |

In the last row, some sessions may already be deleted, and they stay deleted. The bot should not repeat a call whose response carries `x-should-retry: false`. Otherwise it retries timeouts and 5xx responses with backoff, and waits at least `retry-after` seconds on a 429.